**Q: I've used AI add-ins in Office for a while, and "works across files" can mean almost anything. What concretely can Claude do across several Excel and PowerPoint files in a single session?**

With the Claude for Excel and Claude for PowerPoint add-ins, Anthropic says Claude can pass context across multiple Excel and PowerPoint files in one continuous conversation. The specific activities Anthropic lists are reading cell values, writing formulas, merging data sets, editing slides, and carrying the user's conversation across the open Excel and PowerPoint files. Both the spreadsheet work and the slide work belong to the same conversation, so a data set merged in Excel remains part of the context when Claude edits a slide.